A developer at a publishing house sees requests from Claude in her internal service's logs. She knows only the hostname and asks the Claude admin, Wei, how Claude is authenticating to it. Wei has a long list of connectors and doesn't remember what this one was called.

Wei doesn't need the name. In Claude Tag, a federated connection (one where Claude proves its identity with a short-lived signed token rather than a stored credential) appears as a connector on the **Claude's connectors** tab under **Claude's access** at `claude.ai/admin-settings/claude-tag`. The tab's search finds it by name or by host, so he types the hostname.

In that connector's **Access from** table, the connection has a row, and the **Credential** column shows its type. Federated connections come in four types: gateway, AWS role, Google Cloud identity and authorization server.